**Q: Do I have to tap something every time I finish a sentence in Claude's voice mode? And what if it cuts me off?**

No tapping is needed. Claude's voice mode defaults to hands-free mode, in which Claude listens the whole time and answers when you reach the end of a thought. It is designed to tolerate natural pauses, so you can talk at your usual pace without hurrying.

Should Claude jump in too early, start talking again; Claude stops and listens. Hands-free mode performs best somewhere quiet, so background noise is the main condition under which it becomes less dependable.